# How to write `server.json` for an npm MCP server on macOS or Linux

These steps take a TypeScript MCP server that is already on npm and produce the metadata file for the MCP Registry. The Registry is in preview, and it hosts only metadata, not the package itself.

**1. Get the `mcp-publisher` CLI.** Homebrew users can run `brew install mcp-publisher`. The alternative is the pre-built binary. This one-liner detects your OS and architecture (mapping `x86_64` to `amd64` and `aarch64` to `arm64`), unpacks the matching archive, and places the binary in `/usr/local/bin/`:

```bash
curl -L "https://github.com/modelcontextprotocol/registry/releases/latest/download/mcp-publisher_$(uname -s | tr '[:upper:]' '[:lower:]')_$(uname -m | sed 's/x86_64/amd64/;s/aarch64/arm64/').tar.gz" | tar xz mcp-publisher && sudo mv mcp-publisher /usr/local/bin/
```

**2. Generate the template.** Run `mcp-publisher init` in the project directory, then open `server.json`.

**3. Deal with the placeholder variable.** The package entry may hold an `environmentVariables` array with one item, whose `name` is `YOUR_API_KEY`, `description` is "Your API key for the service", `format` is `"string"`, and `isRequired` and `isSecret` are both `true`. Edit it as necessary. In the Registry tutorial's weather server example, the array is removed.

**4. Compare the result.** The finished weather example looks like this:

```json
{
  "$schema": "https://static.modelcontextprotocol.io/schemas/2025-12-11/server.schema.json",
  "name": "io.github.my-username/weather",
  "description": "An MCP server for weather information.",
  "repository": {
    "url": "https://github.com/my-username/mcp-weather-server",
    "source": "github"
  },
  "version": "1.0.1",
  "packages": [
    {
      "registryType": "npm",
      "identifier": "@my-username/mcp-weather-server",
      "version": "1.0.1",
      "transport": {
        "type": "stdio"
      }
    }
  ]
}
```

The top level describes the server through `$schema`, `name`, `description`, `repository` and `version`. The `packages` entry points to the npm package by `registryType` and `identifier`, and it declares its own `version` and `transport`.